The dispatcher is the component of the `cma-sandboxes` Helm chart that hands out work. Anthropic publishes the chart and its images so that Claude Managed Agents (beta) sessions can run on a Kubernetes cluster you own. The dispatcher polls the work queue of the environment and assigns every session a dedicated pod. It's also the sole holder of the environment key, so the session pods don't have that key.